**`status.draining.removal_started`**

`removal_started` is a read-only Boolean in the `status.draining` block of the `anthropic_beta_external_storages` data source in the Anthropic Terraform provider. It is true once a delete has started removing the External Storage, and that removal can't be undone. From then on the storage can't be attached, and another delete finishes the removal.